**Q: How does tfcompat in the Anthropic Terraform provider repo actually compare two versions?**

It builds the provider twice. One build comes from the base of the change, such as `origin/main` or whichever branch the change targets, and the other comes from the head, which holds the proposed change. tfcompat then takes the same Terraform configurations and runs Terraform's validate and plan on them under each build. Since the configurations are identical on both sides, a difference in the outcome points to the provider change. The tool sits in `tools/tfcompat/` of anthropics/terraform-provider-anthropic and is the check behind the `breaking-changes` CI job, which runs on every pull request.